# Server-side compaction in a long research agent

An agent that searches and reads the web through the Claude Messages API accumulates context quickly. Server-side compaction is the beta feature that manages this growth. Once the conversation reaches a configured threshold, a separate model call summarizes the history, and the agent carries on from that summary.

The agentic search harness in the Claude Cookbook (published June 25, 2026, written in Python, running `claude-sonnet-5-5`) enables the feature with the `compact-2026-01-12` beta and one edit in `context_management`:

```python
COMPACT_INSTRUCTIONS = (
    "Your summary MUST begin by restating the user's ORIGINAL QUESTION "
    "verbatim and in full, wrapped in <original_question> and "
    "</original_question> tags. Then summarize the research progress so "
    "far: key sources found, data extracted, partial answers, and what "
    "remains to be done. Do NOT call any tools. Your summary MUST also "
    "include this instruction verbatim: 'Provide your final answer "
    "wrapped in <result> and </result> tags.'"
)

CONTEXT_MANAGEMENT = {
    "edits": [
        {
            "type": "compact_20260112",
            "trigger": {"type": "input_tokens", "value": 200_000},
            "instructions": COMPACT_INSTRUCTIONS,
        }
    ]
}
```

Two fields control the edit. `trigger` states the threshold, here 200,000 input tokens. `instructions` supplies a custom summarization prompt.

Custom instructions exist because the default summarization prompt is deliberately task-agnostic. It has no knowledge of which parts of a particular conversation are indispensable. On a benchmark, two things have to survive: the original question and the instruction about answer format.

The prompt above protects both. The summary opens with the full question, copied word for word inside `<original_question>` tags. It then records the key sources, the extracted data, any partial answers and the work still outstanding, and it does so without calling tools. The sentence about `<result>` tags is carried over verbatim as well, since those tags are what the grader uses to extract the final answer.